After an architecture firm rebranded and moved staff to a new email domain, its security reports started showing each employee twice: one history under the old address and one under the new. The reports match Claude events to people by email.

Compliance API data carries a better key. `user_id` is a stable, opaque identifier for the user account. It has the same value across every Compliance API endpoint and every activity payload, and it stays put when the user's email or display name changes.

The firm should make `user_id` the primary join key in its security information and event management (SIEM) system, joining `actor.user_id` against its identity provider's stable user identifier. `actor.email_address` remains a fallback for matching directory email when no stable ID is available. On Activity Feed records, both fields are present when `actor.type` is `user_actor`, so the join code checks that type first.